**Why does my `allOf` schema fail in Claude structured outputs?**

*I compose types by putting a `$ref` to a base definition and an inline extension together in `allOf`. I read that `allOf` is supported, so what's the 400 about?*

It is supported, apart from two uses. The Claude API returns a 400 error when the schemas inside `allOf` conflict, for example by declaring different `type` values. It also returns one when `allOf` holds two or more schemas and any of them directly contains `$ref`, `anyOf` or `allOf`.

Your base-plus-extension pattern is the second case: two schemas, one with a `$ref`. Writing all the fields out in a single object schema avoids it. JSON outputs and strict tool use share this restriction, though some rules differ on Claude 5.5 and earlier models.